**Four Claude applications, one question: who handles the fallback credit token?**

A platform group reviewed four internal applications that retry refused Claude requests on another model. They were deciding where to use fallback credit, a beta feature in which the refusal returns a token and a retry that sends it is billed as if the second model had held the conversation all along. The point is to avoid paying twice to cache the same content.

*Documentation assistant.* It calls the Messages API with a long cached system prompt, and the team writes its own retry. This is the intended case. Every model has its own prompt cache, so a plain retry would write that prompt to the fallback model's cache at the write price, which is higher than the read price. The team redeems the token in its code.

*Support chatbot.* Its conversations are long and cached, but nobody needs custom retry logic. The group pointed the team to server-side fallback or client-side fallback. Either one applies the credit without token handling.

*Report generator.* Its requests use Resumable Messages. The resumption token already gives the same credit on a retry with another model, so the team uses that. Refusals of requests that turn on `resumption` return `null` in `fallback_credit_token`.

*Operations agent.* It runs on Managed Agents. Fallback credit is limited to the Messages API, so this application has no way to redeem a token and must deal with a refused turn by other means.

Only the documentation assistant ended up with code that reads and sends `fallback_credit_token`. The chatbot and the report generator receive the credit through the mechanisms that they use.